**Q: I opened Claude Cowork once, looked at it for a while, and went back to my inbox. Is that because it's a difficult tool to learn?**

Anthropic's explanation is different. In its description of the webinar "Claude Cowork in an Hour: Where do I start?", Anthropic says people stall "not because it's hard to use." The obstacle it names is choosing a starting point. The idea that "it can do anything" is surprisingly hard to act on when, in the description's words, "you've got forty things due and no idea which one to hand over first." Anthropic presents the webinar as the session for that moment, when someone has heard what Claude Cowork can do, may have opened it, and then has done nothing with it.